**Cached and cited: both on one block**

An application on the Claude API wants a user guide to be reused across requests while Claude still cites it. No trade-off is required, as the two settings are sibling fields on the `search_result` block that holds the guide: `citations` for attribution and `cache_control` for caching. The content must still satisfy prompt caching's rules, including its minimum cacheable lengths.

```json
{"type": "search_result", "source": "https://docs.company.com/guide", "title": "User Guide", "content": [{"type": "text", "text": "..."}], "citations": {"enabled": true}, "cache_control": {"type": "ephemeral"}}
```